**Four mistaken beliefs about evals for Claude applications**

An eval runs a Claude app over input examples and grades each output. These assumptions lead to weak ones.

**"One benchmark can cover the whole product."** A single app may hold ten things worth measuring. A classifier, a summarizer and an agent loop differ in the inputs they take and in how they are graded. Build one eval per flow, starting with the feature that needs a number first.

**"Saving the response text is enough."** The runner should also store `model`, `usage` and `stop_reason` for every case. A report that lacks them cannot derive cost or flag truncated outputs. When a streaming proxy or wrapper hides these fields, a small additive change to its final event exposes them.

**"Tools should always be stubbed in tests."** Stubs, which stand in for real tools and may replay canned results, are the fallback. The preference is real outcomes through the app's real entry point. Stub a tool only when running it is unsafe or unreproducible: it sends emails, writes to databases or deletes files, or it depends on live external state that has changed since. Grading then targets the model's tool calls and response text.

**"Scoring every turn is the most thorough way to grade a chat."** Picture a travel assistant that picks the wrong city early on and then recommends sensible hotels there. Judged alone, the hotel turn earns a "good" while the conversation has gone wrong. The three options are the final response only, each assistant turn independently, and the trajectory as a whole. Grade the conversation outcome by default, and go per-turn only on explicit request.